# Anthropic Interviewer and Study Participation Data

Anthropic Interviewer is a research survey tool. It runs on three Claude plans: Free, Pro and Max. Anthropic's commercial products, such as Claude for Work and the Anthropic API, do not currently offer it. This passage describes how Anthropic treats sessions completed on or after March 23, 2026.

## What a session produces

Four kinds of information are collected when a person takes part in an Anthropic Interviewer session:

1. The responses that the person gives during the interview.
2. Any survey or study metadata associated with the session.
3. Associated account data.
4. Metadata about the participation itself, for example timestamps and session identifiers.

Anthropic's collective name for these four categories is "Study Participation Data". The term is therefore broader than the answers alone, because it also takes in account data and the metadata around the session.

## How Anthropic can use it

A participant's responses may be used for research and improvements. The same holds for the participant's account information, so this use is not limited to the interview answers.

## Who at Anthropic can see it

Inside Anthropic, access follows a need-to-know condition. Anthropic workers who have a need to know are able to access a participant's Study Participation Data. Since that term covers all four categories above, the access relates to account data and participation metadata as well as to the interview responses.